**Verifying Zoom MCP scopes and the live tool catalog**

Two questions come up when verifying the Zoom MCP (Model Context Protocol) server bundled with the partner-built Zoom plugin for Claude. To learn whether the token holds the right MCP scopes, the plugin's OAuth setup guide says to run a simple tool, with `recordings_list` as its example. To learn which tools the server offers right now, a client that exposes protocol inspection should rely on one authority for the live catalog, `tools/list`.